An analytics agent working against a data warehouse needs a map of the reference files for each business domain and guidance for when something goes wrong. Anthropic's warehouse analytics skill template, an outline of agent instructions, puts these two things together at its end, under the headings Knowledge Base Navigation and Troubleshooting Guide. The pair makes up the closing part, titled "PART 3: DATA REFERENCES & RESOURCES". Anthropic published the template on June 3, 2026, in the appendix of its article "How Anthropic enables self-service data analytics with Claude".